**Two endings are announced, five are not**

An email reaches a customer's Admin and Billing members when the customer unlinks an app or when the app's back end ends the connection through the API. Nothing is sent when a developer-side Admin unlinks the customer in the Console, when a refresh token is reused more than 30 seconds after first use, when the approving test user is taken off **Test users**, or when the app is deleted. Approving again with other scopes is silent too, although a replacement connection leaves the customer linked. These seven events end a connection in Linked billing, a Claude Platform beta.